**Since the EFS transcripts and review policies check source identity everywhere, the KMS grant does too, correct?**

It doesn't. The `aws:SourceIdentity` conditions sit on the S3 statements of those two policies. The KMS statement, identical in the verify, transcripts and review policies, has one condition only:

```hcl
{
  Sid       = "EncryptAndDecryptThroughS3"
  Effect    = "Allow"
  Action    = ["kms:GenerateDataKey", "kms:Decrypt"]
  Resource  = aws_kms_key.retention.arn
  Condition = { StringEquals = { "kms:ViaService" = local.s3_via_service } }
}
```

It allows `kms:GenerateDataKey` and `kms:Decrypt` on the bucket's KMS key when the call comes through S3. The snippet is from the review-only Terraform copy of the Amazon S3 setup for Enterprise Frontier Safeguards (EFS) on Claude Platform. Customers run only the file from the **Connect storage** dialog box.